**`allowModsToOverrideDenyRules`**

`allowModsToOverrideDenyRules` is an option on Claude Code's built-in guard, the policy mod loaded ahead of users' mods (plugins that run code inside Claude Code). While it is unset, deny rules take precedence over users' mods. When managed settings set it to `true`, a user's mod that approves tool calls can approve a call past most of the outcomes that stay in place by default, and that includes a `deny` rule.

```json
{
  "pluginConfigs": {
    "cc-plugin-sec-default@builtin": {
      "options": { "allowModsToOverrideDenyRules": true }
    }
  }
}
```